**Q: I've always defended against OAuth mix-up attacks by giving each issuer its own redirect URI. Why didn't MCP just mandate that?**

Model Context Protocol (MCP) proposal SEP-2468 (2026-03-25) considered requiring a unique `redirect_uri` per issuer and rejected it because it doesn't suit MCP's client registration methods. With Client ID Metadata Documents (CIMD), the recommended registration approach, it isn't possible: those documents are static and can't enumerate every issuer. With Dynamic Client Registration (DCR) it is technically feasible, but it is operationally expensive, and DCR's drawbacks in MCP deployments make it a poor thing to rely on for a security property. The `iss` (issuer) parameter from RFC 9207 behaves the same regardless of how the client registered, which is why SEP-2468 chose it.